A sales manager named Devon has a routine: he asks Claude about his quarterly numbers, copies the replies, and assembles a slide deck by hand late at night. He wants one place for both the small questions and the finished deck.

That is what the unified Claude experience, where chat and Claude Cowork share one conversation, offers him. Claude can answer a quick question as it does in chat. It can also take on more complex, multi-step work, such as research, reports, spreadsheets, and presentations, and return that work as finished files Devon can edit. He describes the deck he wants in the message box and receives an editable file.

Devon gets the unified experience on a Pro, Max, or Ultra plan on web, desktop, or mobile. On a Team or Enterprise plan, **Chat and Cowork unified** must be turned on.